**Questions an agency buyer might ask about Claude for Government Desktop**

*What was released, and when?*
Anthropic announced on July 7, 2026 that Claude Code and Claude Cowork were available in Claude for Government Desktop as a public beta. The product is built on the application that commercial customers use, and delivery is through a FedRAMP High authorized environment.

*Who is the contract with?*
It is with Anthropic, which remains both the contracted party and the billing party. No separate relationship with a cloud provider is needed to get started. New customers request access at claude.com/solutions/government.

*Can spending be matched to appropriated funds?*
Yes. Program offices can tie AI spend to appropriated funds by using standard seats, or by defining seat tiers of their own that carry spend and model limits. Purchases of usage come in fixed increments under a hard not-to-exceed cap.

*How does a department share what it has bought?*
Administrators at the department level can allocate seats and prepaid usage to sub-agencies, while allowing every sub-agency to manage its own users.

*Which security documents require an NDA?*
Anthropic's trust center provides two under a non-disclosure agreement. The first is the formal change notification that FedRAMP requires. The second is a penetration-test summary for the new desktop client. Anthropic said that summaries of follow-up penetration tests would be provided once they were available.